A QA tester needs to confirm that last night's bot run actually captured a picture. All she has is a large file with a `.yuv` ending, and she wants to look at it quickly without converting anything.

The guide to the Zoom Video SDK for Linux in the partner-built Zoom plugin (anthropics/knowledge-work-plugins) says captured raw video is in YUV420P, a pixel format, and plays it directly with ffplay:

```bash
ffplay -f rawvideo -pixel_format yuv420p -video_size 640x360 output/video/video.yuv
```

Three flags describe the data to the player. `-f rawvideo` declares raw frames, `-pixel_format yuv420p` names the format, and `-video_size` gives width and height. The guide adds "adjust resolution as needed", so 640x360 is an example value and not a fixed property of every capture. If her bot recorded at a different size, she changes that number to match before running the command.